**How outcome evaluations link back to their outcome (Managed Agents on Amazon Bedrock)**

Evaluation events such as `span.outcome_evaluation_start`, along with a session's `outcome_evaluations` list, point to an outcome through a server-generated ID with the prefix `outc_`. In the beta Managed Agents events API for Amazon Bedrock, that ID is the `outcome_id` of the stored `user.define_outcome` event. The event's timestamp changes meaning over time: `processed_at` first shows when the event arrived, for as long as the outcome waits, and later shows when the server processed it. Outcomes are not available on Amazon Bedrock, where a request carrying the event gets a 400 error.